An artifact is how Claude Cowork gives a cross-functional team one link to a design spec. Ask Claude to publish the spec as an artifact, then refresh it by re-running the skill or by scheduling it. An example prompt:

```
Publish that spec as an artifact for the squad. Keep a "decisions changed since last version" section at the top.
```